`toolSearchEnabled` keeps tool search off in third-party (3P) deployments of Claude Desktop when it is set to `false`. Tool search means that Claude loads connector tools only when it needs them, and v18.57950.1 (2026-12-08) turned it on by default on most gateways. The release warned that requests fail if the gateway refuses the new beta value with an error other than 400 or 422.